**Why is the Auto-fix toggle unavailable on my Claude Code cloud session?**

*I opened a cloud session on our main repo and can't switch on Auto-fix. I didn't change anything in the session. Is it broken?*

Check whether PR Steward is active for you there. PR Steward is the Claude feature that watches GitHub pull requests, and in any repository where it works on your pull requests, cloud sessions don't let you use the **Auto-fix** toggle. To get auto-fix in that repository, turn PR Steward off for yourself. Setting your own PR Steward option to **Off** handles your later pull requests, in every repository. For a pull request that PR Steward is already watching, you also have to stop PR Steward on that pull request.